Anthropic's on-demand webinar "Modernizing Legacy Code with Claude Code" goes inside the code modernization plugin. It explains how the plugin works, then how a viewer can install it and run it on a codebase of their own. The presenters, from Anthropic's Applied AI and Claude Code teams, also show viewers how to get started on their own code.